**Resources in the Model Context Protocol (MCP)**

A resource is data that an MCP server exposes so that an application can include it directly in a prompt. An AI model such as Claude sees that data as part of the prompt and does not need a tool call to reach it. A document such as `report.pdf`, served at the URI `docs://documents/report.pdf`, is one example. Because the tool-call step drops out, resources are a more efficient way to provide context to the model.